**Building a call-and-output trace for MCP tools**

A debugging view that shows each remote tool call beside what it returned can be built from the response alone. With the beta MCP connector, which connects the Messages API to remote Model Context Protocol servers, both the request to the tool and its output are present as content blocks. An identifier such as `mcptoolu_014Q35RayjACSWkSj4X2yov1` ties them together. Read it from `id` on the `mcp_tool_use` block, then find the `mcp_tool_result` block whose `tool_use_id` has the same value.